Parent organizations on Claude Enterprise (claude.ai) have exactly one path to their usage and cost data: an Analytics API key. The reason is structural. These parent organizations do not appear in Claude Console, and they carry no Admin API keys, which are the `sk-ant-admin01-...` keys that Claude Console organizations use for the Admin API.